"Creating a customer service agent with client-side tools" is a Claude Cookbook recipe by Alex Albert, published April 3, 2024. It uses the `anthropic` Python SDK and the Claude API, with the model set to `claude-opus-5-5`, to build a customer service chatbot. The chatbot can look up customer information, retrieve order details, and cancel orders based on what the user asks. Each ability is a client-side tool, meaning a function that runs in the developer's own Python code when Claude requests it. The three tools are `get_customer_info`, `get_order_details` and `cancel_order`, and all of them work on simulated data.